"Fewer than two turns in a hundred would even notice," argues an engineer at a parking-meter software firm who wants to hold the coding agent to short replies. The statement is true of turns and misleading about tasks. In Anthropic's repository-task runs with a 128,000-token output cap (the limit on tokens per turn), turns over 16,384 tokens were 0.56% for Claude Opus 5.5, 0.46% for Claude Fable 5.1 and 1.7% for Claude Fable 5.2. But when a 16,384-token cap actually ended an attempt, the attempt rarely passed the tests: 1 of 66 for Opus 5.5, 9 of 117 for Fable 5.1 and 20 of 226 for Fable 5.2. The firm should judge a cap by how many whole attempts it ends, not by the share of turns that fit under it.